Idira Secure AI Agents, the plugin by Palo Alto Networks that connects Claude to MCP servers and databases through the Idira Identity Broker, lists two tools on its Claude marketplace page. The first is `list_database_targets` and the second is `run_query`. No other tool names appear under the plugin's Tools heading.